Lena operates a proxy in front of Bedrock that listens on port 8443 rather than the default port. Developers point Claude Code at it through a base URL, and she is checking exactly which host value gets signed so that her proxy handles requests properly.

Claude Code 2.1.285 changed this detail on September 29, 2026. For Bedrock, Mantle and Claude Platform on AWS, requests to a base URL with a non-default port were changed to include the port in the SigV4-signed Host header. SigV4 is the AWS scheme for signing requests.

For a base URL such as `https://proxy.example.com:8443`, the signed Host header therefore carries the port along with the host name. Lena should expect that form from clients on 2.1.285, and developers can run `claude --version` to tell her which version they have installed.